Claude has stopped partway through a turn and needs to be told to carry on, with nothing new added. On a message thread (beta, header `message-threads-2026-08-12`), where the Messages API already holds the conversation, you don't write a prompt for this; a new `user` message shouldn't be sent during the pause. Send a continue request that points at the paused response's `id` through `previous_message_id` and has an empty `messages` array. The paused state that calls for this is `pause_turn`.